A product manager is writing the specification for a Zoom App that shows a panel during calls, greets users by name, lists meeting details and books follow-ups. She needs to tell the developers which permissions the app should ask for.

Those permissions are OAuth scopes. The Zoom Apps SDK OAuth reference in the Zoom plugin, a partner-built plugin in Anthropic's knowledge-work-plugins repository, lists four of them under "Required Scopes". The scope `zoomapp:inmeeting` covers in-meeting functionality and is marked as the most common, and it fits her panel. The scope `user:read` reads the user profile, which supports the greeting. Reading meeting details falls under `meeting:read`. Creating or modifying meetings falls under `meeting:write`, the scope that her follow-up booking feature calls for. Her planned features therefore touch all four scopes on the list.